A data analyst at a trade magazine, Hye-jin, wants her Python script to call Claude. Package searches turn up several similarly named options, and she is unsure which one Anthropic itself provides.

The package she needs is `anthropic`. The Claude Cookbook tutorial "How to build a RAG system using Claude and MongoDB" (March 6, 2024) describes it as Anthropic's official Python library, giving access to the Claude family of models, which can understand text and images. In that tutorial, Claude models generate the chatbot's responses from context retrieved out of a MongoDB database, and a Claude API key is one of the listed requirements.

The notebook installs `anthropic` together with its other dependencies:

```
%pip install pymongo datasets pandas anthropic voyageai
```

Of the five names on that line, `anthropic` is the one that gives Hye-jin access to Claude.